# Support runbook: Claude Code users blocked by a Claude apps gateway

This runbook is for a help desk whose users reach Claude through a Claude apps gateway. Ask for the exact message text, then route the ticket.

**Ticket: "It says `spend limit reached` and didn't even retry."**
That behavior is expected. The gateway answers requests blocked by an operator-set spend cap with a `429` marked `x-should-retry: false`, and Claude Code in the terminal shows the message rather than retrying. Send the user to the gateway operator for a higher cap in any of these cases:

- The message contains no reset time or date.
- The reset has passed and requests are still blocked.
- The user hits the cap routinely.

Otherwise the user can wait for the reset.

**Ticket: "It says `This request exceeds your group's budget`."**
The pooled budget of the user's group has been used up. The organization's admins can raise it. The alternative is to try again after the reset named in the message, such as November 1 at 00:00 UTC.

**Ticket: "It says `spend limit unavailable`."**
This message does not show that the user reached a cap, because the cap was never checked. The gateway failed to read its spend records and blocked the request. Tell the gateway operator when the message recurs.

| Message | Who to contact |
| :- | :- |
| `spend limit reached` | Gateway operator |
| `This request exceeds your group's budget` | Organization admins |
| `spend limit unavailable` | Gateway operator, if it repeats |